# Worked example: a notes app adds sign-up from its Claude connector

A small team runs a notes product with a remote connector for Claude. It wants newcomers to create an account with their Claude login as they add the connector. With signing in with Claude (beta), a person who adds it from the Connectors Directory or a chat suggestion sees a dialog box offering **Continue with Claude**.

The team starts with its listing. It is Verified, published and has one server address, which meets the requirement; a Community listing would not. **Authentication requirement** is already **Always required**. One obstacle remains: Claude shows a region picker before the connector connects. The feature allows no such form, whether a region picker or a server URL field, so the picker has to go.

Next come access and pages. One engineer has the Admin role in the team's Claude Console organization. The homepage sits on a domain that the team can prove it controls. A vendor hosts the login page and authorization endpoint, which is acceptable because the team controls both. The product already has a permission screen, where a person lets an OAuth client such as Claude access their notes account.

The Console shows two OAuth apps: one that the website uses for signing in with Claude, and another for Linked billing. The team reuses the sign-in app. Had the product not supported signing in with Claude, the team would have created a confidential client.

For testing, the team copies its connector and authorization server to a test server that the listing doesn't use. It creates a separate, unpublished test app of the same client type, configured alike, registers the test server's redirect URI and gives that server the test app's client ID. The Console Admin manages the listing on claude.ai with the same Claude account, as testing and review require.